Code in a Base44 project reaches remote resources such as entities, backend functions, realtime actors and AI agents through a library made for communicating with base44 services. That library is the base44 SDK. The Base44 plugin in the Claude plugin marketplace, which is for building and deploying Base44 full-stack apps, covers it in a skill named `base44-sdk`.